The category split on the Claude Tag analytics page (`claude.ai/analytics/claude-tag`) reports shares of Slack channel spend. For each billed category, which means Engaged, Proactive and Scheduled, the page shows that category's share of channel spend over a period you pick. The fourth category, Monitoring, is Claude reading its channels and shows as not billed. These shares are approximate, so use your invoice when you need exact amounts.